**Why is my MCP tool's text output raw JSON?**

*My Python MCP tool returns a Pydantic object. I assumed the SDK would format it into readable prose for the model, but the text is just JSON. Bug?*

That is the expected behavior. In the Python MCP SDK (the weather server tutorial uses 2.4.0 or higher), a tool that returns the Pydantic model alone sends that model's JSON as the text of the result. To control the wording, return a `CallToolResult` instead. It lets you send text you formatted yourself alongside the structured content, the JSON data that applications use directly:

```python
return CallToolResult(
    content=[TextContent(type="text", text=text)],
    structured_content=alerts.model_dump(mode="json"),
)
```

In the tutorial's `get_alerts` tool, `alerts` is the Pydantic model, and `text` holds hand-written lines such as `Event:`, `Area:` and `Severity:` for each alert.